**Q: When Claude Code's first fix misses, should I scrap the conversation and write a better prompt from scratch?**

There's no need to. Claude Code is conversational, so you state what you want and then refine it in the same conversation. You might open with:

```text
Fix the login bug
```

Claude investigates and tries something. If the attempt is off, reply with a correction that points it in the right direction:

```text
That's not quite right. The issue is in the session handling.
```

Claude then adjusts its approach. Iterating like this replaces starting over, and it keeps you in a session that holds the history, whereas a new session begins with a fresh context window.